A total of 737 chunks, drawn from 9 codebases, make up the baseline retrieval index in the September 2024 Claude Cookbook guide on Contextual Retrieval. They come from `data/codebase_chunks.json`, which the Python code parses with `json.load` into `transformed_dataset`. Two calls on the guide's vector database class then embed and store them under the name `base_db`:

```python
base_db = VectorDB("base_db")
base_db.load_data(transformed_dataset)
```

The guide's run ends by printing `Vector database loaded and saved. Total chunks processed: 737`.